`/design-sync` is a Claude Code command for React design systems. It takes the components in the design system's repository and publishes them to claude.ai as a Design System artifact, so that your designs use your real components. Run it at the Claude Code prompt from inside the repository. A hint after the command is optional, and the design system's name is one example:

```text
/design-sync Acme DS
```